A Cowork task that runs without any shell commands can happen in one specific setup: the organization has deployed Claude Desktop with its own model provider, and the computer can't run a virtual machine (VM). Shell commands in Claude Cowork normally execute inside that VM when a task runs locally. Lacking it, Claude in such a deployment still carries out the task on the computer and leaves shell commands out.